**Java imports for Claude: which packages hold the client and the request classes?**

Two packages are involved in the Anthropic Java SDK. `AnthropicOkHttpClient` sits in `com.anthropic.client.okhttp`, while `MessageCreateParams` and `Model` come from `com.anthropic.models.messages`. The artifact is on Maven Central:

```kotlin
implementation("com.anthropic:anthropic-java:3.27.0")
```

Obtain the client from `AnthropicOkHttpClient.fromEnv()`. Requests are assembled with a builder: chain the model (Claude Opus 5.6 here), the token limit and the user's text, finish with `build()`, and hand the result to `client.messages().create(...)`. The reply comes back through the `content()` method.

```java
import com.anthropic.client.okhttp.AnthropicOkHttpClient;
import com.anthropic.models.messages.MessageCreateParams;
import com.anthropic.models.messages.Model;

static void main() {
    var client = AnthropicOkHttpClient.fromEnv();
    var params = MessageCreateParams.builder()
        .model(Model.CLAUDE_OPUS_5_6)
        .maxTokens(1024)
        .addUserMessage("Hello, Claude")
        .build();
    var message = client.messages().create(params);
    IO.println(message.content());
}
```